# Decision Guide: Which Zoom App Running Context Supports a Feature?

In the Zoom Apps SDK, a running context is the surface of the Zoom client where an app is loaded, and it determines which APIs the app can call. The questions below follow the reference in the partner-built Zoom plugin from Anthropic's knowledge-work-plugins repository.

**Does the feature need only user information?** Any context will do, because User APIs are available in all eight.

**Does it need Meeting APIs?** Full access comes with `inMeeting`, `inWebinar` and `inCollaborate`. Access is limited in `inImmersive` and `inCamera`. A feature that depends on Meeting APIs cannot work in `inMainClient`, `inPhone` or `inChat`, which have none.

**Does it involve sharing, invitations, breakout rooms or recording?** The reference lists these, along with all meeting APIs, as available in `inMeeting`. That context is the primary and most common one, and the app appears in it as a sidebar panel during a meeting.

**Is the session a webinar?** `inWebinar` works much like `inMeeting`, but it is initially available only to the host and panelists. The role from `getUserContext()` is `'host'`, `'panelist'` or `'attendee'`, and the plugin's example sets attendees apart:

```javascript
const user = await zoomSdk.getUserContext();
if (user.role === 'attendee') {
  // Limited functionality for attendees
}
```

**Does it call Layers APIs?** They are supported in `inMeeting`, `inWebinar` and `inImmersive`, and `inCamera` offers them for the camera only. `inMainClient`, `inCollaborate`, `inPhone` and `inChat` do not offer them.

**Does it take over video rendering?** Two Layers API contexts describe that state. Replacing gallery view with a full-screen custom layout corresponds to `inImmersive`, which follows a call to `runRenderingContext`. Placing an overlay on the user's camera feed corresponds to `inCamera`.